Lucía teaches pharmacology and is preparing a lecture on how well-known medicines work. For each one she wants to state which target it acts on, whether it blocks or activates that target, and where the claim comes from.

The `get_mechanism` tool of the ChEMBL connector in Claude supplies that. It accesses manually curated mechanism of action data for approved drugs, describing how a compound interacts with its biological target, for example "Cyclooxygenase inhibitor". Entries carry action types such as INHIBITOR, AGONIST, and ANTAGONIST, together with supporting references. The data covers approved drugs, which suits her lecture list. Lucía connects ChEMBL in Claude's Settings > Connectors and asks about a drug by name, for instance by requesting the mechanism of action for pembrolizumab.